Hammering an endpoint that keeps answering 429 can drain the request budget that all of a parent organization's Compliance API keys share. Each call that passes the shared limit and is then stopped by this endpoint's lower limit, also keyed to the parent organization, has already cost one shared request. Reading the `anthropic-ratelimit-requests-*` headers takes care too: they report whichever limit did the refusing, and otherwise the limit with fewer requests remaining. This behavior belongs to the Security posture endpoint and its own limit.